An M&A associate is profiling a company that has announced it will sell one of its divisions. The revenue table still includes that division, and her managing director cares about what will remain.

Content Quality Rule 14 of the tear-sheet skill in the S&P Global plugin (GitHub repository anthropics/financial-services) covers this case. If a company has announced a pending divestiture of a segment or business unit, the skill tells Claude to add a footnote or parenthetical to the segment table. Its example reads "Mobility* — *Pending divestiture, expected mid-2026".

For Corp Dev and IB/M&A tear sheets, the rule also calls for a one-line note below the segment table showing pro-forma revenue and revenue mix excluding the divested segment. The purpose is to let readers evaluate the "go-forward" business without doing the math themselves.